Detecting AI-driven fabricated references of the kind documented by Topaz et al. (Lancet 2026) calls for more than confirming that an identifier resolves. One method is to take the title given in the citation and compare it with the record actually found at the cited identifier. That cross-check is performed, one citation at a time, by `verifyCitation`, a tool of the Scholar Sidekick plugin in the Claude marketplace.